Cedric Murray leads a web team that has `disableWorkflows` turned on. He still wants automated reviews on pull requests and the occasional deep review of a branch, and he asks whether that setting blocks them.

As of Claude Code 2.1.285, it usually does not. Code Review's pull request reviews and `/ultrareview` run even when `disableWorkflows` is on. There is one exception: if the machine running the review has `disableWorkflows` set by its own administrator, through MDM (mobile device management) or the managed-settings file, the reviews do not run.

So Cedric checks where the setting comes from on the machine doing the review. If IT placed it there through MDM or the managed-settings file, the reviews stay off.